Where does a reviewer on Claude Platform on AWS find a flagged message that was sent with a user profile? Not through an API read: such messages are unreadable that way, and the same holds on Claude Models on Google Cloud (Anthropic managed). If the workspace has a Case bucket, the reviewer should open the message's Transcript file in it. Naming the profile in the request is no workaround, because on both platforms Anthropic's beta Safety Cases API fails any message read that sends `anthropic-user-profile-id`.